**Q: I assumed that once Claude condenses the early part of a long chat, those original messages are deleted. I've been drafting a novel in one conversation for days and I'm nervous about losing chapter one.**

Chapter one isn't thrown away. The condensing you describe is automatic context management: as a chat nears the limit of the context window (the amount of content Claude can process and remember at once), Claude summarizes earlier messages to keep the conversation going. Your full chat history is preserved through that process, so Claude can still reference the earlier material after summarization. This feature requires code execution to be enabled, so confirm that it's on if you're counting on it for a long drafting session.